# Diagnosing prompt cache misses in an async tools agent

**Symptom:** An agent on the Claude Messages API uses prompt caching and async tools, and cached content keeps being invalidated. With async tools, a slow call gets a running result (`status: "running"`) first and a late result afterward, and Claude can call the wait tool to pause. A late result is appended to the end of `messages`, so it usually leaves cached content untouched. Look for one of these causes.

**The wait tool was just added.** That changes `tools`, which invalidates the cache.

**The last response was empty or left out of `messages`.** The new result then goes into the `user` message you sent last, which can invalidate the cache from the previous result on. When editing that message, leave its other blocks as they are. A wait call's answer stays beside the new result, since it records how the wait ended.

**A response ended at a `compaction` block.** A late result sent right after it can invalidate the cache starting at the call's latest result before the block.

**Tool result clearing runs repeatedly.** `clear_tool_uses_20250919` never removes an async call or its results, even once the call has ended. They can hold the prompt above an `input_tokens` trigger, which is the default, so each new ordinary result can cause an older one to be cleared, with an invalidation each time. Set `clear_at_least` so that clearing happens in larger batches.

**The wait was longer than the cache's lifetime.** Before the cache expires, send the previous request again with `max_tokens: 0`. That request is the one Claude answered with the wait call. Certain requests can't use `max_tokens: 0`.